**I'm cleaning up after some experiments and Terraform just won't destroy an RBAC group I made with the Anthropic provider. I never turned on any kind of protection. What's going on?**

The protection is on by default. The `anthropic_beta_rbac_group` resource in the Anthropic Terraform provider has a single optional argument, the Boolean `deletion_protection`, and its default is `true`. While it is `true`, Terraform refuses both to destroy the group and to replace it, because either action deletes the group.

Removal takes two steps in order. First set the argument to `false` and apply that change:

```terraform
resource "anthropic_beta_rbac_group" "example_beta_rbac_group" {
  name                = "Engineering"
  deletion_protection = false
}
```

Only after that apply can you destroy or replace the group.